**unsplash-chatbot (Zoom Team Chat sample)**

unsplash-chatbot, hosted at github.com/zoom/unsplash-chatbot, is one of Zoom's official Team Chat sample applications. The Team Chat samples reference of the Zoom plugin, in Anthropic's knowledge-work-plugins repository, describes it as an image search bot that integrates the third-party Unsplash API with database storage. Its listed features are the Unsplash integration, database persistence with SQLite or PostgreSQL, image search and display, and storage of user preferences. The reference recommends it for external API integration patterns.